Each outside service connected to a Claude API application needs its own review of how it handles data. Anthropic's commitment not to store prompts and responses at rest does not extend to what third-party websites, tools, or other integrations process, although a given provider may offer something comparable. Two further categories also lie beyond that commitment: flagged content and legal holds. All of these are stated exclusions from Legacy ZDR, which stands for legacy zero data retention.